**`permission_policy` in an MCP toolset of `anthropic_beta_agent`**

`permission_policy` appears in two places in a `tools.mcp_toolset` entry of the Anthropic Terraform provider's `anthropic_beta_agent` resource: in `default_config`, for all tools from an MCP server, and in each item of `configs`, for one tool. Both have the same three optional attributes, `always_allow`, `always_ask` and `auto`. The schema lists no nested fields for any of the three, so each is written as an empty object.

```terraform
default_config = { permission_policy = { auto = {} } }
configs = [{
  name              = "example_tool"
  permission_policy = { always_ask = {} }
}]
```